**The hour that never arrives**

"We have sixty minutes, so why did this die at thirty?" asks an engineer whose city-planning tool drafts zoning impact studies with `claude-fable-5-1`. She had enabled Resumable Messages, the beta (header `resumption-2026-10-08`) that can return a resumption token for continuing an unfinished turn, and she changed nothing else.

The untouched default is the trap. The server timeout, meaning how long the API works on one request, is 60 minutes unless shortened. Her tool runs on Claude Models on Google Cloud (Anthropic managed), where a request can end after 30 minutes. That comes before the default timeout, and a request that ends this way has no resumption token.

Her fix is to send the top-level `server_timeout_minutes` field with a value from 15 to 29. The turn can then pause first, with `stop_reason: "server_timeout"`, and she resumes it if it has a token.